Network loss halfway through a response and unparseable tool-input JSON share one remedy in a TypeScript program that streams Claude through the beta `client.beta.messages.toolRunner`. The turn is re-issued on a freshly built runner, and the program gives up after a capped number of failures in a row. A genuine API error gets different treatment and is passed up to the caller. The test that sorts them is `err instanceof Anthropic.APIError`, which is false for both recoverable cases and true for errors from the API.